A Claude Code turn that began at standard speed stays at that speed even if you run `/fast` midway, because fast mode then waits for the following turn. The case differs for a turn that began in fast mode, was switched off and is switched on again: the higher speed resumes with that turn's next request. A model change doesn't wait either. Should enabling fast mode make Claude Code switch models, the running turn's next request already goes to the new model.